After updating an agent that drafts translations, Rafael, a localization engineer, needs to confirm exactly which revision each Claude Managed Agents deployment runs and where its sessions execute.

The `anthropic_beta_deployments` data source in the Anthropic Terraform provider answers both questions for every entry in `items`. The `agent` attribute is a reference to the agent the deployment runs, resolved to a concrete version, so it names a specific one. It has two fields: `id` (String) and `version` (Number). The separate `environment_id` attribute is the ID of the environment where the deployment's sessions run.

```hcl
data "anthropic_beta_deployments" "all" {}

output "agent_versions" {
  value = { for d in data.anthropic_beta_deployments.all.items : d.id => {
    agent       = d.agent.id
    version     = d.agent.version
    environment = d.environment_id
  } }
}
```

Rafael compares each `version` with the number he expects.